After subagents are folded into the main agent or merged, the main agent may reply from a tool at hand and skip the fuller lookup a specialist did. Plain tasks in neighbouring domains expose this when run at least twice and graded on a fact that requires the whole lookup. After a fold, or after a subagent becomes a tool, it may also choose the wrong skill or tool, or use none. A plain task for every domain and several ambiguously worded asks spanning two domains, all scored on outcome, expose that. Anthropic's single-agent-loop-kit break map labels the first "shortcut" and the second "wrong pick".